A developer at an accounting practice pasted a join call from an older snippet into the client portal, and people can't enter a password-protected Zoom meeting. The password she typed is correct. Looking closely, she sees that the field in her code is spelled with a capital W.

That spelling is a known trap. In Zoom Meeting SDK Component View for the web, which renders a meeting inside a page, the field passed to `client.join` is `password`, not `passWord`. The Zoom plugin's "Custom Meeting UI (Web)" guide, in Anthropic's anthropics/knowledge-work-plugins repository, lists "Wrong password field name in the wrong view" among its common failure points. Its example uses the lowercase form:

```javascript
await client.join({
  signature,
  sdkKey,
  meetingNumber,
  userName,
  password,
});
```

Her fix is to rename `passWord` to `password` in the object given to `client.join`.